**The advisor tool with Claude Fable 5.2**

The advisor tool has a model restriction when it is used with Claude Fable 5.2. The advisor, meaning the model placed in the advising role, has to be either Claude Fable 5.2 or Claude Mythos 5.2. Anthropic states this condition in the claude.com changelog entry for the two models, where it also describes Mythos 5.2 as the same model as Fable 5.2.